**`claude plugin install` on an installed plugin**

`claude plugin install` became more informative for already-installed plugins in Claude Code 2.1.277, released September 18, 2026. When run on a plugin that was already present, it said whether the marketplace offered a newer version by reporting one when it existed, and it named the command to use:

```bash
claude plugin update
```